A developer building a bug-triage assistant pastes log files, chunks of source code and notes from earlier runs into one long prompt. It is clumsy, and she wants the agent to have these materials available as it works.

Claude Managed Agents (beta) handles this with resources: the files, GitHub repositories and memory stores attached to a session. Her logs fit a `file` resource, her code fits `github_repository`, and her carried-over notes fit `memory_store`, which gives persistent cross-session memory. A file is uploaded through the Files API and then attached by ID, as in this TypeScript:

```ts
const file = await client.beta.files.upload({
  file: fs.createReadStream("data.csv"),
});

const session = await client.beta.sessions.create({
  agent: agent.id,
  environment_id: envId,
  resources: [
    { type: "file", file_id: file.id, mount_path: "/data.csv" }
  ],
});
```

Here `agent.id` and `envId` identify an existing agent and environment.